**Deciding whether to hand work to an agent**

Two questions help sort tasks: is the work complex and valuable, and is a mistake survivable? Programming passes both, since it demands real expertise while its errors can be found and repaired. A high-stakes decision fails the second question when a wrong result could bring serious safety or economic harm, so avoid agents there. For Claude agents, this criterion is called high-value tasks with low error costs.